**Focused toolsets**

A focused toolset is a small, well-defined group of tools in which each tool has a clear purpose. Agents built on Claude work best with a small number of simple tools of this kind. Claude Code and Computer Use are both designed this way, and the focused toolset is one of the characteristics that makes them effective.